**How to apply the administrator options added in Claude Code 2.1.271**

Claude Code 2.1.271 (September 14, 2026) added four options that matter to people who run Claude Code for an organization.

1. **Mark up internal chargeback rates.** Chargeback means billing usage back to internal teams. The release accepted a `multiplier` above 1, up to a ceiling of 10, in two places: the `modelPricing` managed setting and the `pricing` block of the Claude apps gateway. Set it in whichever of the two holds the organization's rates.

2. **List allowed domains for a cloud environment.** In the admin settings of Claude Code on the web, open the Cloud environments editor and choose Custom network access. The option added there offered the same allowed-domains list as the environment dialog on claude.ai/code.

3. **Account for fast mode in remote sessions.** The release brought fast mode to Claude Code Remote sessions on cloud runners and on self-hosted runners. Either the host's fast-mode setting or `/fast` typed in the session applied. Both routes worked only where the organization allowed fast mode.

4. **Label host drains on self-hosted runners.** Start the runner with the path of a marker file:

```bash
claude self-hosted-runner --drain-marker-file /var/run/runner-drain
```

The path here is an example. If that file existed when a SIGTERM drain took place, the runner reported its exit to the server as a host drain. The flag affected telemetry only, so it is a reporting aid and not a control over how the drain proceeds.